# Three Ways to Nudge Claude Mid-Conversation, Compared

A coding harness wants to tell Claude "run the tests before finishing" during a tool loop. Under preserved thinking, the Claude API verifies each replayed `thinking` block against the conversation that preceded it, so the way that note enters and leaves the history matters.

| Approach | Beta needed | Effect on earlier thinking |
|---|---|---|
| Inject text into a user turn, strip it on the next request | No | Breaks the check |
| Turn-scoped system message with `clear_at: "next_user_message"` | Yes | Safe if earlier copies stay |
| Text block after the `tool_result` blocks | No | Safe if left in place |

**Inject and strip.** Removing the note rewrites a turn that was already sent, and so does slipping a note into an old turn afterward. The diagnosis header reports `reminder_stripped`, `history_block_stripped` or `block_inserted`, with kind `blocks_removed` or `blocks_inserted`. Regex cleanup of reminder tags is the usual code behind it.

**Turn-scoped system message.** Append a `role: "system"` message after the tool results and mark it with `clear_at: "next_user_message"`. The client keeps resending every previous copy exactly where it was.

**Plain text block.** Without the beta, add the note as a text block following the `tool_result` blocks and never remove it.

On Claude Sonnet 5.5, send neither of the two safe forms after every tool result.

Choosing system messages brings a storage duty. Once in the conversation, they are history like any other message. Re-rendering one in place reports `system_block_rerendered`, and dropping several, as happens when a sub-agent transcript is replayed without them, reports `system_blocks_stripped`. A transcript store has to persist system messages and return them verbatim.